**Q: What sports info can Claude pull up, and why is there no scoreboard graphic? I'm on desktop.**

Depending on what you ask, Claude can provide recent results and live scores, upcoming games, league standings and rankings, and detailed game stats, including box scores and player stats. The exception is golf and NASCAR, for which detailed game stats are not available.

The missing graphic is expected. Sports data is currently displayed as text on all platforms, so there is no visual widget for it on web, desktop or mobile. This differs from weather and recipes, which have visual displays on web and desktop when web search is enabled.